**Q: How much do Datadog's engineers actually use Claude Code? Looking for a number.**

The description of Datadog's session at Code with Claude in San Francisco gives two figures. It says that 90% of engineers at Datadog adopted AI coding tools for production work in the four months leading up to the talk, and that Claude Code drove two-thirds of that usage. The two numbers measure different things. The 90% counts engineers who took up AI coding tools of any kind for production work, while the two-thirds is Claude Code's share of the resulting usage. It is therefore not a claim that 90% of Datadog engineers used Claude Code specifically.